**Stakeholder guide: what each team gains from moderating with Claude**

Selecting a moderation approach for user-generated content affects several groups. This guide takes each group's main concern and relates it to a reason for using Claude instead of a traditional ML or rules-based system.

**Finance and engineering leads** care about spend and delivery dates. Traditional ML methods draw heavily on engineering resources, ML expertise and infrastructure, and human moderation systems are costlier still. With Claude, a sophisticated system can be running in significantly less time and for much less money.

**Policy owners** want the written guidelines applied the same way to everyone. Claude uses advanced reasoning to interpret complex moderation guidelines and apply them uniformly. That consistency helps ensure fair treatment of all content and reduces the chance of inconsistent or biased outcomes, which can erode user trust.

**Support staff** answer users who ask why a post was moderated. Claude can produce detailed and coherent justifications for its decisions, suitable for users or regulators. Such transparency is important for building trust and ensuring accountability.

**Regional teams** need coverage beyond one language. Traditional ML typically calls for a separate model or extensive translation per supported language, and human review calls for a workforce fluent in each. Claude classifies content in various languages with neither separate models nor extensive translation processes.

**Media feature owners** ship posts that combine pictures with words. Multimodal support means handling more than one media type, and Claude analyzes and interprets content across both text and images. It therefore suits environments where different media types have to be evaluated together.